An engineer is writing an internal inventory of the Claude calls in a document-comparison service. Next to each call goes its endpoint and data handling status. One call lets Claude reason before replying, and he needs to know precisely which endpoint the status is tied to.

That call uses thinking, the feature that lets Claude work through a problem before it answers. Thinking is eligible for zero data retention (ZDR), with restrictions for Covered Models, and it is HIPAA eligible, apart from thinking titles. The applicable endpoint for both is `/v1/messages` used with the `thinking` field, which is the Messages API.

In the Python SDK, such a request looks like this on Claude Opus 5.6:

```python
client = anthropic.Anthropic()

response = client.messages.create(
    model="claude-opus-5-6",
    max_tokens=16000,
    thinking={"type": "adaptive"},
    messages=[{"role": "user", "content": "Compare these two drafts."}],
)
```

His entry reads "`/v1/messages` with `thinking`."